**We want our own scanner to get first look at what staff upload to claude.ai. Is there a supported feature for that, and how airtight is it?**

File checks fit that need. They are a beta feature for Claude Enterprise organizations: when a member makes a covered upload on claude.ai, Anthropic sends the file's details to your AI security server, which allows or denies it before the file is stored or reaches Claude.

Airtight overstates it. Only some uploads are covered, the check is not a hard boundary, and a member determined to bypass it can succeed. Confirm eligibility before you plan around it too, because certain organizations, including those on a HIPAA-ready Enterprise plan, can't use file checks.